**Changing How Claude participates from Slack**

**How Claude participates**, the Claude Tag setting for when Claude replies in a channel, can be changed by asking Claude in that Slack channel. To turn automatic replies off:

```text
@Claude only respond in this channel when someone @-mentions you
```

To turn them on:

```text
@Claude respond to messages here even when nobody mentions you
```

Claude confirms the change. It declines, however, when an Owner or a Claude Tag admin has set **Channel member edits** to **Block**.